A front-end engineer has finished a Zoom app that lays out a whole meeting for a book club, and she now plans a version that decorates only her own camera. She wonders whether the rendering and the measurements work the same way in both.

They differ, according to the Layers API reference in the Zoom plugin's zoom-apps-sdk skill (anthropics/knowledge-work-plugins). In the Zoom Apps SDK Layers API, Immersive Mode renders on-screen in a standard WebView, and its coordinates are CSS pixels relative to the meeting canvas. Camera Mode renders off-screen, called OSR (Off-Screen Rendering), in CEF, the Chromium Embedded Framework. Its coordinates are raw pixels relative to `renderTarget`, which defaults to 1280×720 and is configurable.

For the camera version she bases positions on `config.media.renderTarget.width` and `config.media.renderTarget.height`, taken from the object returned by `zoomSdk.config()`.